**Oversight of local tools that members run with Claude**

An administrator may want to withdraw a local integration from use, and an organization may want to audit such integrations. Revoking is available to administrators, while full audit capability is something that Enterprise organizations receive. Both apply to desktop extensions, which are Model Context Protocol (MCP) servers bundled with MCPB that run locally in Claude Desktop.